**Is it mandatory to declare my metrics before the first hill-climbing run? I haven't written a `metrics` list yet.**

No. If `_state.json` (the state and report config for the `/claude-api hillclimb` eval loop) has no `metrics` key, the report infers the metrics from the union of grade keys found in your `results.jsonl` rows.

Declaring them lets you override that inference. Each entry carries an `id` and a `kind` such as `binary`, `judge` or `float`, and can add a `label` or a `better` direction. Order matters with several metrics: the report's headline is the first `binary` metric, or the first entry when none is binary.

```json
{ "metrics": [
    {"id": "pass",      "kind": "binary", "label": "Pass"},
    {"id": "quality",   "kind": "judge"},
    {"id": "verbosity", "kind": "float",  "better": "lower"}
] }
```